**What does `settings = {}` do on a Claude Tag channel or workspace in Terraform? I'm hoping it means "change nothing".**

It does the opposite: applying `settings = {}` clears `enabled`, `instructions`, `model`, `environment_id` and `guest_policy`. The channel and workspace resources in the Anthropic Terraform provider require `settings`, and Terraform clears each of those five that you omit. The channel or workspace then inherits the setting, and the stored value can't be recovered.

"Omitted means unchanged" holds for direct requests to the Claude Tag API (beta, Claude Enterprise organizations only), not for Terraform, so declare every value you want to keep. If the channel or workspace stores a restricted runner pool in `environment_id`, an apply that would clear it fails with `runner_pool_restricted` and stores none of that resource's changes.